The SAP Fiori MCP Server is a plugin for Claude Code. Its page in the Claude plugin marketplace is at claude.com/marketplace/plugins/sap-fiori-mcp-server. The listing describes it as an "MCP server for SAP Fiori development tools for Claude Code", meaning the plugin takes the form of an MCP server and the tools it brings into Claude Code are tools for SAP Fiori development.